**Which Claude platforms validate the `uprof_` ID per request, and what error should my handler catch?**

Four of them check the user profile ID, which identifies the end customer a request is for, on every request:

- the Claude API
- Claude Platform on AWS
- Claude Models on Google Cloud (Anthropic managed)
- Microsoft Foundry deployments hosted on Anthropic

A failed check returns a `400` error of type `invalid_request_error`. A malformed ID such as `not-a-profile` is one cause, and an organization mismatch is another. This list doesn't include Amazon Bedrock or Claude Models on Google Cloud (Google managed), so look up how those two platforms check the ID instead of assuming the same behavior.